Tool definitions and `tool_result` blocks on Claude Platform both take up room in the context window. The definitions describe the tools that Claude may call, and the `tool_result` blocks carry what those tools returned, piling up as a conversation continues. An agent that runs for a long time with many tools, or across many turns, can use all the available context before its task is complete.